**Removing one family and keeping everything else**

Farid manages software for a publishing house that has decided not to offer Opus models to staff. His workaround was to list every other model by hand in the configuration of Claude Desktop on third-party (3P), which meant that newly added models stayed missing until he remembered to type them in.

Claude Desktop 20.10192.0 or later has a key that works the other way around. `deniedModels` is a list of Claude models to turn off. All others stay available, including the ones that the provider adds later. This value turns off every Opus model:

```json
{
  "deniedModels": ["opus"]
}
```

The order of the rollout matters. An earlier version of Claude Desktop doesn't recognize the key, so Farid updates the devices first and then lists the models.